**Design note: state, secrets and teardown for Managed Agents in Terraform**

This note records how we operate Claude Managed Agents through the Anthropic Terraform provider, which is in beta.

**State storage.** Terraform state is the record of what a configuration manages. For this provider it holds system prompts, memory content and inline skill files as plain text. We therefore keep it in a backend that is encrypted and access-controlled.

**Secrets.** The provider offers write-only arguments for secret values, and their names end in `_wo`. They require Terraform 1.11 or later. Each secret comes from an ephemeral variable:

```hcl
variable "service_secret" {
  type      = string
  ephemeral = true
}
```

Every `_wo` argument we use is paired with its matching `_wo_version`. To rotate a secret, we supply the new value and change the version, since that change is what sends it. Exact argument names come from each resource's Terraform Registry page.

**Removal.** `deletion_protection` defaults to on for the types that have it, though some types lack it. Where it applies, both a destroy and a replacement fail until an apply of its own has disabled protection, so retiring a protected resource takes two runs. A person sees the plan and agrees before any apply, destroy or change that turns protection off.

**Far-reaching destroys.** Two types get extra review. Removing a skill takes all of its versions along. Removing a workspace archives it with no way back, and its API keys end.